**Cases can be written, responses only read**

In a customer-held Amazon S3 bucket for Enterprise Frontier Safeguards (EFS), one IAM role may read and list both `review-cases/*` and `review-responses/*`. It may put objects under `review-cases/*` if the request uses SSE-KMS with the bucket's key, yet it has no write or delete permission under `review-responses/*`. The read, list and write access disappears when the source identity is `anthropic-efs-review-removal`. That role is the review role, governed by the policy `anthropic-efs-review-${var.bucket_name}` in the Terraform file. Its published form is review-only, and the version to run comes from the **Connect storage** dialog box.